**Q: What must our LLM gateway support for Claude Desktop compaction?**

Your gateway needs to do three things:

1. Stream responses.
2. Return the provider's `usage` object.
3. Forward errors unchanged.

Compaction is how sessions in Claude Desktop's Claude and Code tabs keep a long conversation inside the model's context window: the session asks the model for a summary in one request and carries on from it. All three behaviors are needed for that to work through a gateway. The third has a specific role when a request exceeds what the gateway or provider accepts, because the session compacts and retries only when the provider's too-long error reaches it unchanged.